Hiro, a freelance copywriter, has a product sheet and an offer email from a client who sells desk lamps, and he needs ad ideas for X by the afternoon, including one video. The `x-ads-creative-brief` skill in the X Ads - Automations.app plugin on the Claude marketplace fits this task. It tells Claude to pull a supported benefit, a proof point, an action and the offer terms from the materials provided, so Hiro supplies his two documents. Claude then drafts three distinct hooks, the opening lines of an ad, each with one CTA (call to action). For video, the skill calls for sound-off captions, text for viewers watching without audio. The skill is one of 12 read-only skills in the plugin.